**Q: I dropped my Claude Fable 5.2 agent to `medium` effort to save tokens, and now it quits partway and asks whether it should keep going. Do I have to go back up?**

Try a prompt change first. Claude Fable 5.2 is more likely to stop early on agentic work at lower effort levels, so at `low` or `medium` your system prompt should tell it to finish the whole task. Text like this is a start:

```text
# Finishing work
Please avoid stopping while you still owe work the user asked for. Be persistent and do not stop unless needed.
```

You can extend it to say that errors and timeouts should be diagnosed and worked through, while deliberate blockers should be left alone and reported. Apply the change to new conversations only, since editing `system` on a resumed conversation can cause a 400 error.